A data analyst writes a small plugin to hide tools she finds distracting, and notices that her company's tools still reach the model.

Claude Code's sec-default mod causes this at `tool.offer`. It continues past the `user` tier, where a person's plugins run, for tools whose provider tier is the organization's `prepend` or `append`. It does the same by name for a tool of a server that policy names or delivers (including one on `allowedMcpServers` that a person configured), a tool of a plugin that policy seats or turns on (including one left in the `user` tier), and every `mcp__` tool where the server file cannot be read.

The aim is that a person's plugin cannot keep from a model a tool it could not take off the pool. Other tools pass. Because `provider` is the tool's, her plugin can still keep a built-in tool from the model inside an organization's agent.